**Decision guide: new files or reused files for a replacement MCP tunnel**

After archiving a compromised MCP tunnel in Claude Enterprise, you set up a new one. Whether the old configuration files can carry over depends on the old tunnel. Take the first case that fits.

**Case 1: the old tunnel's banner read "This is a beta tunnel."** Start with new files.

- On Helm, write a new `values.yaml`. Chart 3 refuses the values and images of chart 2, the research preview's chart.
- On Docker Compose, create a new directory. The old `.env` can still contain the old token or key.

**Case 2: you keep your Helm values or `.env`.** Wait until the Owner creates the new tunnel, then update the files before you install.

| Deployment | What to change |
| --- | --- |
| Helm | Update `tunnel.id` and `tunnel.domain`, and point `tunnel.connectTokenSecret` at the new token's Secret. |
| Argo CD | Make those same changes in the Application, under its existing name. |
| Docker Compose | Update `TUNNEL_ID` and `TUNNEL_DOMAIN` in `.env`. |

Argo CD users can safely keep the Application's name because its stack is stopped. They also note the current `setup.skip` value and set `setup.skip: false`. Once the first sync succeeds, they put the earlier value back and restore automated sync.

Docker Compose users who keep their directory replace the usual directory preparation commands with one command, run inside that directory:

```bash
sudo install -d -m 0700 -o 65532 -g 65532 data
```